When Claude API requests carry `cache_control` markers yet keep missing the prompt cache, the code that feeds the start of the prompt may be producing slightly different bytes each time. Find the changing value and decide what to do with it: remove it if nothing relies on it, force it to render identically on each call, or place it later than the final `cache_control` breakpoint. Patterns that alter the prefix this way are called silent invalidators, and they are worth searching for during code review.